**Default `--alpha`, `--power` and `--dropout` values**

`--alpha`, `--power` and `--dropout` are three arguments that the clinical-trial-protocol skill (Anthropic's anthropics/healthcare repository) passes to `scripts/sample_size_calculator.py`. Alpha is the Type I error rate and dropout is the expected dropout rate. If the user has not supplied values, the skill fills in 0.05, 0.80 and 0.15 respectively. The same defaults apply whether the endpoint is continuous or binary.

```bash
  --alpha [user provided or 0.05] \
  --power [user provided or 0.80] \
  --dropout [user provided or 0.15] \
```